The `file` object replaces conversation content in an Inference hooks file frame, the request about an upload (Claude Enterprise only; file checks are in beta). It has five fields:

- `file_name`: string
- `media_type`: string
- `size_bytes`: integer or null
- `sensitivity_labels`: object, always present, giving what Anthropic found when it looked for labels
- `content`: object, always present, giving the file itself or the reason it isn't sent